Reviewing logs at a hospital that is preparing for the Claude Enterprise HIPAA configuration, an observability engineer finds full prompts and replies from Cowork tasks in his collector. A colleague had tried to switch that off by leaving the relevant setting blank.

The blank value is the cause. Cowork monitoring sends events to the OpenTelemetry collector that the organization sets up. When the Claude Desktop policy key `otlpContentCapture` isn't set, those events can include prompt text, model responses and tool inputs, and Claude Desktop reads an empty string as if the key weren't set. The value has to be the two characters `[]`, which makes the events carry metadata only. On Windows, the registry value under `HKLM\SOFTWARE\Policies\Claude` is:

```reg
"otlpContentCapture"="[]"
```

On macOS, the configuration profile uses `<string>[]</string>` for the same key.